**Q: Did Anthropic put out something with Uber's head of security about AI agents? Who is he, and what does it cover?**

Yes. On October 13, 2026, Anthropic published an interview in its Perspectives category titled "Uber's CISO on building an insider threat program for AI." The subject is Philip Martin, Uber's Chief Information Security Officer (CISO). He discusses the importance of monitoring and observability for AI agents, and how Uber's open-source tooling works alongside Enterprise Frontier Safeguards, which Uber worked on with Anthropic's team. Martin leads the team that protects Uber's data and the riders, drivers and couriers who use the platform. Uber runs one of the world's largest real-time marketplaces, with over 40 million trips and delivery orders a day.